**Referent: a law-firm workspace connected to Claude**

Referent is a plugin in the Claude marketplace. Its listing describes it as a "Legal AI Native CRM for law firms," where CRM stands for customer relationship management, software that keeps a business's records about its clients. The plugin links Claude to a firm's Referent workspace over MCP (the Model Context Protocol).

Seven kinds of workspace content are reachable through that link: clients, matters, tasks, time tracking, calendar, documents, and billing. A matter, in legal practice, is a single case or piece of work that a firm handles for a client.

The plugin's matter-brief skill works at the level of one matter. Its job is to get a user up to speed on that matter in Referent, and it is meant for the moment when the user asks what is happening on it. The skill covers six topics:

- the status of the matter
- its chronology, meaning the events in the order they occurred
- upcoming deadlines
- recent documents and correspondence
- open tasks
- the financial position

Some of these topics share their names with areas that the MCP connection covers. Tasks and documents, for example, appear both among the workspace content that Claude can reach and among the subjects of a brief. A lawyer who asks Claude what is happening on a particular matter is making the kind of request that matter-brief was written for.